# /tags and /project in Claude Code compared

Claude Code has two commands for spend attribution in eligible Claude Enterprise organizations. `/tags` puts a tag, meaning a reporting code such as a cost code, on the session. `/project` sets a Claude project, and the work then uses that project's tags in place of session tags.

**What each needs.** Typing `/tags` in the terminal or VS Code requires version 2.1.345 or later. `/project` also requires 2.1.345 or later, plus signing in with your Claude account on your own computer, and it takes the project's ID or URL. Both commands rely on feature-flag fetching and don't appear with telemetry turned off. When `/tags` isn't available, restart Claude Code or run Developer: Reload Window in VS Code.

**How long each lasts.** A project set with `/project` holds until Claude Code restarts. In the terminal, adding `--save` keeps it for that folder. Session tags come back when a terminal conversation is resumed on the same computer, on 2.1.346 or later. New conversations, earlier versions, and a reloaded VS Code window all need `/tags` again.

**What can't be overridden.** If an admin set the project with the `attributionProject` setting, `/project` can't change it.

**Where session tags reach.** Within Claude Code they work in the terminal, on the web, in VS Code, in routines, and in the desktop Code tab, where sessions on your computer need Claude Desktop 19.9903.0 or later. The same kind of tag works on Cowork, in the cloud or on your computer, and on chats outside projects on web and desktop, Research included.